When Claude misses a Microsoft 365 document that you know exists, give it a more precise target. Asking for the file by its exact filename is one way to do that. People using a work or school account have a further option in Claude's Microsoft 365 connector: telling Claude which specific SharePoint site to look in. SharePoint requests need that kind of account.